An IT consultant returns to a client project after months away and needs a quick list of what Claude gained in 2026 for connecting to outside applications.

Anthropic gave that list on July 28, 2026. It said that during the year it had shipped support for new extensions to the Model Context Protocol (MCP), alongside features that make MCP easier to build on and deploy. It named four:

- MCP Apps, which let servers render interactive UI directly in the conversation.
- Enterprise-managed auth, which lets admins provision MCP connectors for a whole organization through their identity provider.
- Observability for developers building connectors, a performance dashboard for connectors published in the directory.
- MCP tunnels, in research preview, which connect Claude to MCP servers inside a private network without exposing them to the public internet.

The consultant should note the research preview label on MCP tunnels when briefing the client.